What goes in the tool list when you want Claude to operate a browser or desktop through Anthropic's SDK tool runner, the helper that runs the agentic loop? The answer is the object you created from the driver class, passed as it is. After `const browser = new ExampleBrowser();` in TypeScript (a made-up class standing in for a real provider's driver), you write `tools: [browser]`. Python uses `tools=[browser]`. The rule covers both the browser toolset and the computer toolset, each in beta.